Handling an issue, referring it elsewhere or doing both is the professor's call when a law school clinic client raises something outside the practice area of their intake. So that the student also sees such issues, Anthropic's legal-clinic plugin has Claude write all of them into the case summary rather than deciding what happens to them. The instruction appears in the cross-area issue spotting step of the `/legal-clinic:client-intake` skill.